An estimator at a machine shop gets a request for a bracket that closely resembles one the plant modelled before, except that the flange is longer. She wants to reuse the old model without damaging it.

The geometry estimate contract in the claude-for-manufacturing plugin, in Anthropic's claude-plugins-official repository, calls this path B: a different prior part's model is adapted and saved as new. The estimate sets `origin` to `adapted_from_prior` and names the source model in `base_model_ref`. In the contract's sample, that reference records that the prior version was read again after the run, and a question asks the estimator to confirm the changed dimension.

```yaml
geometry_path: B
model:
  origin: adapted_from_prior
  base_model_ref: "fusion://Fairview/parts/PN-4402-A v7 (version read again after the run: v7)"
  document_ref: "fusion://Fairview/estimates/EH-RFQ-0930_L1_PN-4402-C_R1"
questions_for_estimator:
  - "Adapted from PN-4402-A v7: flange_length 2.000 -> 2.394 in (drawing p1, view A, zone B2). Prior model untouched. Confirm."
```